**Blue, green, red: storing converted Zoom frames for Windows**

For Windows, converted video pixels are written three bytes apiece with blue first, then green, then red:

```cpp
rgbBuffer[yIndex * 3 + 0] = (unsigned char)B;
rgbBuffer[yIndex * 3 + 1] = (unsigned char)G;
rgbBuffer[yIndex * 3 + 2] = (unsigned char)R;
```

Here `yIndex`, the position in the luma plane, equals `y * width + x`. The matching U and V values are found at `(y / 2) * (width / 2) + (x / 2)`, which halves both coordinates and the width. This layout comes from the YUV420-to-RGB routine `ConvertYUV420ToRGB` in the Zoom plugin's `video-sdk/windows` skill.